`AnthropicApiException` in the C# Claude SDK catches every error response, and `AnthropicSseException` catches an error event in a stream. `AnthropicServiceException` handles both kinds. `AnthropicIOException` is for a connection failure before a response arrives. `AnthropicException` covers all of these but leaves out two cases that use .NET's own types: a client timeout is `TaskCanceledException` in `System.Threading.Tasks`, and a mid-stream connection drop is `IOException` in `System.IO`.